`CLAUDE_CODE_CERT_STORE` selects where Claude Code gets the CA (certificate authority) certificates for its TLS connections. It accepts a comma-separated list of sources, and its default is `bundled,system`. The `bundled` source is the Mozilla CA set shipped with Claude Code. The `system` source is the operating system's trust store, and it is read only on runtimes that have `tls.getCACertificates`, which means the native binary or, for npm installs, Node 22.15 or later.

```bash
export CLAUDE_CODE_CERT_STORE="bundled,system"
claude
```